# Code review: component paths in a Claude Code `plugin.json`

The manifest under review, from `.claude-plugin/plugin.json`:

```json
{
  "name": "deploy-tools",
  "agents": "./custom-agents/",
  "skills": ["./extra-skills/deploy/SKILL.md"],
  "outputStyles": "./styles/",
  "dependencies": ["secrets-vault"],
  "metadata": { "catalogId": "cat-123" }
}
```

**`agents`: change required.** The value is a directory, but agent entries have to be `.md` files. List them one by one.

**`skills`: change required.** This is the opposite mistake. Skill entries must be directories, so name a folder and drop the file.

**`outputStyles`: fine.** It accepts a directory or a file, as do `workflows` and `experimental.themes`. Those three, with `agents` and `skills`, are the path-only fields: one path or an array of paths, and nothing inline.

Suggested replacement:

```json
{
  "agents": ["./custom-agents/reviewer.md", "./custom-agents/tester.md"],
  "skills": ["./extra-skills/", "."],
  "outputStyles": "./styles/"
}
```

**On the author's question about inlining components.** A path relative to the plugin root works for every component key. Inline configuration is accepted by four of them: `hooks`, `mcpServers`, `lspServers`, and `experimental.monitors`. Beyond that, `commands` takes an object map, and `mcpServers` takes MCP bundle paths and URLs.

**`dependencies`: please confirm.** The field lists plugins that must be enabled for `deploy-tools` to work, and a bare name is resolved in this plugin's own marketplace. If `secrets-vault` is published in another one, use the `"name@marketplace"` form or the object form with `name`, `marketplace`, and `version`.

**`metadata`: fine.** A catalog ID is the sort of author-owned data this free-form object is for. Claude Code doesn't read it, so expect no behavior from it.